The server-side agentic loop, which drives server tools such as web search and code execution for Claude, can go further per turn inside the Message Batches API. A batch request has no open connection that must be maintained, so its loop may complete more iterations than a synchronous Messages API request would before returning `stop_reason: "pause_turn"`. A pause is still possible in a batch, and it means the turn is unfinished.